Hoping to shrink its prompts, a museum-guide chatbot on Claude Haiku 5.5 switched from inline artwork images to stored references, and the token count did not move. That is expected. The Files API (`file_id`) does not reduce the tokens an image costs, so it does not work as an image cap. Downscaling at ingestion is the preferred way to make images affordable.

The Files API solves a different problem. Haiku 5.5 has preserved thinking, where the Claude API checks each `thinking` block against the conversation that produced it. If the bot re-fetches an artwork's URL or re-encodes a visitor's upload between turns, the bytes can drift, and an earlier turn no longer matches. Referring to that content by `file_id` is meant for exactly this case: content whose bytes would otherwise change between turns.